Whose work is being covered, your customers' or your own team's? On Claude Models on Google Cloud (Anthropic managed) and Claude Platform on AWS, that question picks the route to Enterprise Frontier Safeguards (EFS). For customers, setup begins with the Verification Portal. For your own team, you reach out to your Anthropic account team instead of using the portal. That second case is EFS in an internal organization.